A consultant has finished the sample deal and now holds his own folder: PDFs, spreadsheets, slide decks and emails, some of them sent by the other side of a negotiation.

To build the knowledge-wiki quickstart from his own documents, he sets `COOKBOOK_DOCS` to a folder of provenance-stamped `.txt` files. The function `kw.normalize_any` converts PDFs, Word, Excel, PowerPoint and email to text.

The quickstart's README attaches a warning to this step: Office files from a counterparty are untrusted input. It gives three ways to handle them. He can convert them in a container, convert them on a machine he doesn't mind exposing to a malformed file, or convert them to text first with a tool he trusts. The quickstart is in `managed-agents/knowledge-wiki` of the anthropics/claude-quickstarts repository.